Platform-specific attestations, namely iOS DeviceCheck and Android Play Integrity, could address localhost impersonation of clients that use Client ID Metadata Documents, according to Model Context Protocol (MCP) proposal SEP-991 (created 2025-07-07, now a Final historical record). In that attack, someone reuses a legitimate client's metadata URL and localhost port to intercept the authorization code. The developer would run a backend service that consumes the DeviceCheck or Play Integrity signatures and returns a JWT usable as `private_key_jwt` authentication for the `token_endpoint_auth_method`. The drawback is that these attestations are not universally available.